**Change checklist: four transitions that affect Claude Code server-managed settings**

Server-managed settings are the Claude Code configuration that Owners edit under **Organization settings > Claude Code > Managed settings** on claude.ai. On an Enterprise plan they can be divided into group configurations, one per group of members, with a catch-all for anyone who matches none. Each transition below needs a step of its own.

**Moving from Enterprise to Team**
- Expect one policy for everyone. On a Team plan the settings apply uniformly to all users, since group configurations require Enterprise.
- Before the move, copy the settings that members need into the organization-wide configuration.
- Then switch to organization-wide mode, which applies that configuration to everyone.

**Replacing the SCIM directory**
- Groups can be synced from an identity provider through SCIM. Configurations attached to the old directory's groups don't carry over to the new directory's groups.
- Plan time to add those configurations again.

**Deleting a group configuration or the catch-all**
- Copy the settings out first, because neither can be restored after deletion.

**Falling back to endpoint-managed settings**
- Endpoint-managed settings are those deployed to devices through MDM, registry policies or managed settings files. Clearing the server-managed settings hands control to them, though not instantly.
- Every machine holds on to its cached settings until it next fetches successfully.
- Ask developers to restart Claude Code, because startup-only keys such as `model` stay in effect until they do.
- Confirm the result with `/status`, which shows the active managed source.